**Clicking through setup or scripting it**

A theater company's script-annotation tool runs in an EKS pod that already has a token mounted for Anthropic. The developer doesn't know what to create on Anthropic's side, and would like to automate it for later clusters.

Workload Identity Federation (WIF), which exchanges the pod's token for Claude API access, needs three resources there:

- A federation issuer that registers the cluster's OIDC issuer URL.
- A service account that the workload maps to.
- A federation rule that matches the token's claims and targets that service account.

For the guided route, open the Workload identity page in the Claude Console (`platform.claude.com/keys/workload-identity`), click **Connect workload**, and select the **AWS** tile. The wizard walks through all three and creates them. For automation, send the same values to the Admin API. Each additional EKS cluster needs an issuer of its own.